After recording a hiring tool in her company's EU AI Act register, product counsel Aisha expects a checklist of duties to appear. The ai-inventory skill in Anthropic's claude-for-legal ai-governance-legal plugin deliberately gives no such lookup. It holds that the mapping from systems to AI Act articles is complex and changing, so obligations are worked out in conversation.

Following any write to the inventory, the skill has Claude say:

> Recorded. When you're ready to walk through obligations for this system, just ask — I'll do it in-conversation and flag where the AI Act article mapping needs your verification. I don't derive obligations from a table because the mapping is complex and changing.

To get the obligations, Aisha asks for that walk-through. She then checks the flagged article mappings herself, because verifying them is the lawyer's job.